"Quick Probes" is the sixth step of the Zoom plugin's Meeting SDK Linux runbook in Anthropic's knowledge-work-plugins repository. It contains three short tests. The first verifies that init/auth succeeds before any join/start attempt. The second verifies that the join/start flow completes once on the target platform without stale state. The third verifies that the core media controls, which are audio, video and share, respond to expected events.